**I still paste in Anthropic's long frontend-design snippet so my pages don't look machine-made. Claude Opus 4.8 needs all that too, right?**

It needs less. The lengthier prompt snippet in the frontend-design skill was Anthropic's recommendation for earlier models. Claude Opus 4.8 requires less frontend design prompting than previous models to avoid the generic patterns that users call the "AI slop" aesthetic, and it produces distinctive, creative front ends from more minimal guidance.

A short `<frontend_aesthetics>` block works well: one that rules out overused fonts, cliched color schemes, and predictable layouts, and asks for unique fonts, cohesive colors, and animations. To vary Claude Opus 4.8's cream-and-serif default, pair that block with a concrete design spec or a request for options before building.